A marketing manager has been lent to the team writing her company's sale document. Her first draft is full of enthusiastic adjectives, and the bankers send it back asking for something more sober. She wants to know what standard to write to.

The drafting guidelines in the cim-builder skill, part of the Investment Banking plugin in Anthropic's anthropics/financial-services repository, describe one for a Confidential Information Memorandum (CIM). The tone should be "Professional, factual, compelling but not hyperbolic". The narrative should tell a story about why the business is attractive, defensible and positioned for growth. Charts and graphs should show financial trends, market size and competitive positioning.

Every claim also needs data behind it. The skill illustrates this by replacing "Strong growth" with "Revenue grew at a 15% CAGR from 2021-2024", where CAGR is compound annual growth rate. She can rewrite her claims the same way with her company's own figures.